The Event Handling Pattern is an example file in the partner-built Zoom plugin, which lives in Anthropic's knowledge-work-plugins GitHub repository. It sits among the plugin's Video SDK materials for React Native. Its central recommendation has two parts: attach event listeners early, and send every type of event through one centralized state handler. The Zoom plugin itself is a Claude plugin for planning, building and debugging Zoom integrations.